**Connectors that need input when they are enabled**

Some directory connectors need input at the moment they are enabled, and only the settings in claude.ai can accept it. While a Claude Enterprise organization has no Connector for such a listing, the Admin API cannot enable it. The way forward is for an owner to enable the connector in claude.ai, which also approves the members' Connector Request. A call to `POST /v1/organizations/connector_requests/{directory_connector_id}/approve` for one of these connectors fails with HTTP 400 and error code `connector_requires_setup`. The Connectors API is in beta and does not serve Claude Console organizations or those with HIPAA readiness enabled.